Familiarity with AI implementation was the reason one legal technology company gave for its fast start with Claude. Its chief executive said the team was "up and running with Claude in no time at all," and Anthropic's customer story credits the company's deep expertise in AI for the pace. The speaker was Max Junestrand, CEO of Legora, which builds tools for law firms and in-house legal teams.